The Claude Cookbook notebook "Latency Optimization on the Claude API" costs about $20 in API credits to run from top to bottom. It recommends running cells live only when there is a reason to experiment with the inputs. The notebook also carries a warning about reproducibility: latency changes with service conditions, so results may not replicate from one run to the next.